The MCP spec dated 2025-11-25 is the one behind the mcp-server-dev plugin's statements on the status of CIMD and DCR, the two auth flows that its reference files cover. Since those statements are tied to a spec version, Anthropic's plugin includes them among its version pins, with a last verification in 2026-03. They are found in the `build-mcp-server` skill's `auth.md` reference.